**If I want those QuickDesign captions that flash one word at a time, that's `--words-per-line 1`, right? And what do bigger numbers do?**

Right. The `--words-per-line` flag of `quickdesign video subtitle`, the QuickDesign CLI's captioning command, controls how much text a caption line holds. A value of 1 gives single-word, TikTok-style captions. Setting it to 3 gives a phrase, and a value from 8 to 12 gives a full sentence.

The style presets already carry such values: `tiktok` and `reels-pop` use 1, `karaoke` uses 3, `default` uses 5 and `minimal` uses 8. The quickdesign skill in anthropics/claude-plugins-community advises against setting `--words-per-line 1` with the `minimal` style, because single-word captions are a `tiktok` style choice.